**Updating a cost spreadsheet for Claude Sonnet 5.5**

Priya keeps the budget for a small software team. Her spreadsheet has a row for what the team pays when Claude Sonnet 5.5 rereads prompt content it has already stored, and she has heard that the rate changed. She wants the right number for that cell.

The charge she is tracking is the prompt cache read price, which is billed per million tokens read from the cache. Anthropic cut this price on Claude Sonnet 5.5 in half. The old rate was $0.20 per million tokens, and the rate is now $0.10 per million tokens.

Priya should replace $0.20 with $0.10 in the Claude Sonnet 5.5 row only. Cache read prices differ by model, so the $0.10 figure should not be copied into rows for other Claude models.